Host entries in self-hosted Claude Managed Agents need three checks during setup of workload authorization grants (beta). An `mcp.allowed_hostnames` entry with no port allows every port, so name each port in use instead. A new private host whose DNS records you control is also listed under `mcp.private_hostnames`, with the port left out. `CMA_MCP__ALLOWED_HOSTNAMES` overrides the file whenever it is set, even to an empty value, so change the variable too.